Context editing is a context management capability of Claude 4 models that automatically manages the context so that long sessions stay manageable. It comes with two strategies. Tool use clearing (`clear_tool_uses_20250919`) removes old tool results when the context grows large. Thinking management (`clear_thinking_20251015`) manages extended thinking blocks and requires thinking to be enabled. Developers can configure the triggers and the retention policies for context editing.